**Q: My Claude Managed Agents session wrote a report and some charts. What's the Python for getting them out of the session and into a Slack thread?**

Download each file's content through the beta Files API in the Anthropic Python SDK, then upload it with the Slack client of your Bolt for Python `app`. The Claude Cookbook's Slack data analyst bot does it this way:

```python
outputs = client.beta.files.list(scope_id=session_id, betas=["managed-agents-2026-04-01"])
for f in outputs.data:
    if not f.downloadable:
        continue
    content = client.beta.files.download(f.id).read()
    app.client.files_upload_v2(
        channel=channel, thread_ts=thread_ts, filename=f.filename, content=content
    )
```

`client.beta.files.download(f.id).read()` fetches the file, and `files_upload_v2` posts it under its own filename in the thread identified by `channel` and `thread_ts`. The `downloadable` check skips the user's uploaded input, which the listing also includes.